A QA tester reports that the test tone from a Windows telehealth waiting-room app blasts in one build and is barely audible in the next. The tone is generated in code and sent through a Zoom Video SDK virtual microphone. According to the "Send Raw Audio" example in the Zoom plugin of anthropics/knowledge-work-plugins, audio that is too loud or too quiet is caused by PCM amplitude out of range.

Amplitude here is the size of the 16-bit signed sample values. The fix is to normalize them to the ±32767 range. As a reference point, the example uses an amplitude of 16000, which corresponds to 50% volume:

```cpp
const double amplitude = 16000;  // 50% volume
```

Its `GenerateSineWave` function multiplies the sine value by this amplitude before casting each sample to `short`.